**What the launch-your-agent skill does and what it avoids: a comparison**

The design decisions behind launch-your-agent, Anthropic's Claude Code skill for building on Claude Managed Agents, often come as a chosen behavior paired with a rejected one. The audience is a technical founder who is self-directed and already inside Claude Code.

| Topic | The skill does this | The skill avoids this |
|---|---|---|
| Machinery | It shows the curl and `ant` commands. | It does not hide them. |
| Opening | It gives a couple of warm sentences, 2–3 archetype examples and an open question. | It has no boundaries block, version vocabulary or process talk. |
| Caveats | It raises them briefly at the moment they matter. | It does not put them in the opening. |
| Questions | It takes one cluster at a time and uses AskUserQuestion for enumerable choices. | It never asks more than one open-ended question per turn. |
| Limits | It treats sub-second latency and live phone calls as hard limits. | It does not present defaults as hard limits. |
| Cost | It relies on `max_iterations: 3` as the only quiet cost default. | It has no spend-limit step. |

Three rows need more detail. On questions, the founder's first answer is followed by one open follow-up, so they can explain before suggestions or menus arrive. On limits, building a UI over the agent is fine, and gated write-actions (`always_ask`, paper or sandbox variants) can be in v0, the first version, when the founder wants them, because drafts-first is advice and not a "never". On cost, the skill mentions that runs cost cents and requires nothing in the Console.